**Q: I've been poking around the Zoom Windows Meeting SDK for a contacts and presence API. I assumed it would hang off `IMeetingService` like chat and participants do. Is that where it is?**

No, presence and contacts are reached through `IAuthService`. According to the singleton hierarchy guide in the partner-built Zoom plugin (Anthropic's knowledge-work-plugins repository), the path has two steps:

```
IAuthService → GetNotificationServiceHelper() → GetPresenceHelper()
```

The first call leads to `INotificationServiceHelper`, which the guide places at Level 2 of the SDK's tree of singletons, and the second leads to `IPresenceHelper` at Level 3. One more level sits below it: `IBatchRequestContactHelper`, at Level 4, handles bulk contact operations such as batch invites. Chat and participants do start from `IMeetingService`, but presence and contacts start from `IAuthService`.